Between $500 and $2,000 is what a single long-form thought leadership piece could cost before distribution under the traditional process, and the full stack of content needed one to three weeks. The time went into hour-long interviews every week, several editing rounds, approval cycles, and then reworking the material separately for LinkedIn, newsletters and other channels. These figures come from Anthropic's case study of Pressmaster, a startup that uses Claude to shorten that process.